**Q: Our self-hosted Claude Managed Agents config on 0.15.0 has `inference.attribution` set. I assume the new release ignores settings it no longer uses, so can I leave it in?**

No, leaving it in keeps your server from starting. In releases after 0.15.0, the presence of `inference.attribution` blocks startup, and so does its variable form, `CMA_INFERENCE__ATTRIBUTION`. Look for both and delete whichever you have as part of preparing the upgrade.

If you're wondering about identifying information on requests, the newer releases attach it every time: each model call that your server makes to the Claude API carries the session ID, the agent ID, and the environment ID.